**Typos that no longer get underlined**

On a freshly issued Linux laptop, a technical writer keeps sending prompts full of typos because nothing marks them as he types. He has started drafting in a text editor and pasting the result in.

The likely reason in Claude Desktop on third-party (3P) is the managed-configuration key `disableNonessentialServices`. When it is `true`, the app doesn't download spellcheck dictionaries on Linux, and without a language's dictionary, misspelled words in that language aren't underlined.

Windows is affected more narrowly. In Claude Desktop 20.24353.0 or later, the same setting stops dictionary downloads on Windows for the languages that Windows can't check itself.

He can ask his administrator whether the key is `true`. Its default is `false`. Changing it back also unblocks icon, artifact-preview, and MCP App widget fetches, because the one key controls all of them.